Once the price appears, a mutual insurer's prototype car insurance chat simply goes silent, and drivers leave unsure what to do. The developer storyboarded the middle of the conversation but never its full arc.

Anthropic's example of an ideal car insurance chat with Claude runs from start to finish. Claude warmly greets the customer. Asked about a new electric car, Claude gives relevant coverage information, then answers questions on unique electric vehicle needs accurately, with links to the sources. If the customer raises something unrelated to insurance or cars, Claude clarifies that it does not discuss unrelated topics and steers back to car insurance.

On a quote request, Claude asks adaptive questions, requests the quote generation API tool with the collected details, and presents the result naturally. The ending that the prototype lacks comes last: Claude answers follow-ups, guides the customer to the next steps in the insurance process, and closes the conversation.